Hana's company uses Claude Platform on AWS. While preparing to attach the company's own encryption key to a workspace, she looks for the extra validation value a former teammate at another organization mentioned, and she cannot find one for her setup.

According to the documentation for `anthropic_beta_workspace` in the Anthropic Terraform provider, the key configuration required by the CMEK (customer-managed encryption key) integration guide includes a separate value used during key validation, unless the organization is on Claude Platform on AWS. On that platform no separate validation value exists. The organization's own key is validated against the Workspace's own `compartment_id` when the key is attached.

Order therefore matters for Hana. If her key policy uses the compartment condition, she adds the Workspace's `compartment_id` to it first, and only then attaches the key through `external_key_id`. A key-policy problem is reported as an error on the attach request.